# Decision guide: steering Claude Haiku 5.5 output without a prefill

An assistant prefill is an assistant turn placed last in `messages` so that the model carries on from it. The technique works on Claude Haiku 4.5 when thinking is off. On Claude Haiku 5.5 it produces a 400 error regardless of whether thinking is on, so every Messages API request must close with a user turn. Choose the replacement by asking what the prefill accomplished.

| The prefill was there to... | On Claude Haiku 5.5, use... |
| --- | --- |
| Force an output format | Structured outputs |
| Limit a classification to fixed labels | Tools with enum fields |
| Skip a preamble | A system prompt that asks for a direct answer |
| Resume an interrupted reply | A user message carrying the continuation |
| Remind the model of context | The user turn |

For a resumed reply, the user message can read: "Your previous response was interrupted and ended with `[previous_response]`. Continue from where you left off."

**If you chose a tool, does the model need to reason before calling it?**

* No: force the call by setting `tool_choice` to `any` or to a named tool. Claude Haiku 5.5 skips thinking in that case, and the tool call is the first thing in the response.
* Yes: send `tool_choice: {"type": "auto"}` and explain in the prompt when the tool should be used. This lets Claude Haiku 5.5 think first.

**Were sampling parameters part of the steering?**

Code that paired a prefill with `temperature`, `top_p`, or `top_k` should drop those fields too. On Claude Haiku 5.5 they are omitted, and prompting takes over the job of guiding behavior. A ticket classifier, for example, can define each label in its prompt and list the labels in a tool's enum field.